A controller at a manufacturing company builds a pie chart of Claude plugin invocations by team, and the slices add up to more than the company-wide total. She assumes that someone exported a team twice.

The export is probably fine. Her data came from the Claude API endpoint `GET /v1/organizations/analytics/plugins` with `group_by[]=rbac_group_id`, which breaks usage out per RBAC group. That grouping attributes a user to every group they held at any point during each covered UTC day. An engineer who belongs to both a design group and a quality group appears under both, and so does someone who switched groups midday.

Grouped rows are therefore not an exclusive partition, and they can sum above organization-level totals. She should show each group's figure on its own, for example as bars, and take the company total from a request without `group_by[]`.